**Claude Models on Google Cloud (Anthropic managed): who runs it, who signs in and who bills**

Claude Models on Google Cloud (Anthropic managed) is the name of the offering through which the full Claude Platform is available on Google Cloud. Anthropic described it on its page for a webinar with Google Cloud scheduled for November 17, 2026. That description divides the arrangement into four parts: operation, access, billing and capability.

Operation belongs to Anthropic. The page says so in one sentence: "Anthropic operates the platform."

Access runs through Google Cloud. A team uses its existing Google Cloud IAM credentials, where IAM stands for Identity and Access Management. The work takes place from the Google Cloud account that the team already runs.

Billing also runs through Google Cloud. Usage draws down the team's Google Cloud commitment, and it appears on a single Google Cloud invoice.

Capability is described in terms of agents. According to Anthropic, teams can use the offering to build agents that do four kinds of work: they work with files, run code, use skills and handle long-running tasks.

The table below summarizes where each part sits.

| Part | Arrangement |
|---|---|
| Platform operator | Anthropic |
| Account | The team's existing Google Cloud account |
| Credentials | Existing Google Cloud IAM credentials |
| Spending | Drawn down from the Google Cloud commitment |
| Invoice | A single Google Cloud invoice |